`ANTHROPIC_COMPLIANCE_ACCESS_KEY` is the environment variable that Anthropic's shell and cURL samples for the Claude Compliance API read the key from. `ANTHROPIC_ADMIN_KEY` holds a Console Admin API key, the kind created in the Claude Console.

```bash
export ANTHROPIC_COMPLIANCE_ACCESS_KEY=sk-ant-api01-...
export ANTHROPIC_ADMIN_KEY=sk-ant-admin01-...
```

The distinct name keeps the Admin API key from overwriting a Compliance Access Key if you provision both. Substitute `$ANTHROPIC_ADMIN_KEY` in the samples when calling the Activity Feed with an Admin API key.